Shift leads at a bakery franchise want a notification when the recipe-scaling plugin they use switches releases. The developer's first attempt listens for "updated" and fires on every new build instead.

Three events on the Compliance API Activity Feed cover versions for a Claude Enterprise organization using the Plugins API:

| Event | Emitted when |
| --- | --- |
| `claude_plugin_version_created` | A version is stored. |
| `claude_plugin_updated` | A new version is uploaded to an existing plugin. |
| `claude_plugin_served_version_updated` | The served version changes. |

The served version is the one members are given, and it can be rolled back or promoted with `POST /v1/organizations/plugins/{plugin_id}`. The shift leads care about that change, so the notifier should key on `claude_plugin_served_version_updated`. The other two events suit a build history.